Claude Duet, a proactive agent, has memory, so it can become more tailored to a user who gives it feedback and direction. Three kinds of direction are useful. The user can ask for visuals, such as a timeline or chart, to understand something quickly. The user can reinforce a format by asking, when a reply is organized well, for that format from now on. The user can also share priorities by saying what's urgent and why, and what can wait.